An inventory tool for a bicycle shop already builds an `httpx` client for its supplier calls. The developer hands that same object to the Anthropic Python SDK so that calls to Claude can share its network settings, and gets a `TypeError`.

The error arises because the SDK sends its requests with `httpx2`, an API-compatible fork of `httpx`. The two are separate packages, and the `http_client` argument accepts only an `httpx2` client. That argument is the place to customize HTTP behavior, including proxies and transports, so the fix is to give it a client of the right kind:

```python
from anthropic import Anthropic, DefaultHttpxClient

client = Anthropic(
    http_client=DefaultHttpxClient(
        proxy="http://my.test.proxy.example.com",
    ),
)
```

`DefaultHttpxClient` comes from the `anthropic` package and also preserves the SDK's default configuration, such as timeouts and connection limits.